**Unified Claude missing after a configuration change**

When Unified Claude, the combined view of chats and tasks, disappears from Claude Desktop on 3P (third-party deployments) although an administrator meant to enable it, check the spelling of the value. Writing `Standard` instead of `standard` produces the opposite result, because an unknown non-empty value counts as `off`. Omitting the setting entirely would have worked, since the app falls back to `standard` when nothing is set. The key that behaves this way is `desktopHome`.